`/written-consent`, a skill in the corporate-legal plugin of Anthropic's claude-for-legal repository, drafts board and committee consents but does not circulate them. Its output is for the attorney to review and send through their own process. Nor does it track returned signatures. The signatory checklist it produces, a list of the directors who must sign, is only a starting point, and signature tracking is either manual or handled by the user's document management process.